**Q: How does the privacy check work in the product-legal launch review?**

Privacy is category 2 of the Eight-Category Launch Review Framework in Anthropic's Product Counsel plugin (`product-legal`). It asks "New data collection, new purpose, or new sharing?" The review looks at what data is touched, whether it is new or existing, whether the current privacy policy covers the purpose, and whether any new third party sees it. Before concluding that a new notice, consent or assessment is required, the privacy regimes of the affected users' jurisdictions are to be researched.

The category is auto-skipped when no data changes, as with pure UI work or pure infrastructure without new logging. For common findings, the framework refers to the PIA (privacy impact assessment) skill in the privacy-legal plugin.